An operations engineer who manages the web servers for an online music school hears from developers that lessons will not run in HD and that something about response headers is to blame. The Zoom plugin's troubleshooting guide for the Zoom Video SDK on the web lists a missing SharedArrayBuffer among the causes of video staying at 360p. A page can test for it directly:

```javascript
const sabAvailable = typeof SharedArrayBuffer === 'function';
if (!sabAvailable) {
  console.warn('SharedArrayBuffer not available - add COOP/COEP headers');
}
```

When the test fails, the fix belongs on the server. Two headers, known together as COOP/COEP, have to be sent:

```
Cross-Origin-Opener-Policy: same-origin
Cross-Origin-Embedder-Policy: require-corp
```